**Avoiding checks that silently never run**

A verification can disappear without any warning when the instructions name an exact command and that command turns out to be unavailable. Stating the aim and the acceptable proof avoids this, since the checking agent holds every tool the writer agent has and can work out how to find the evidence. In Claude Managed Agents (beta), the checking agent is the Outcomes grader, and the matching rubric advice is to describe the goal rather than the steps.